**Q: A colleague told me that about four out of five sellers gave good feedback on Cox Automotive's AI-written car listings. Is that accurate?**

That matches the published figure. According to Anthropic's case study, Cox Automotive achieved 80% positive feedback from sellers using listing descriptions generated with Claude. The number describes how sellers responded to the descriptions. Cox Automotive generates used vehicle listing descriptions in Autotrader Private Seller Exchange (PSX), its product for consumer peer-to-peer vehicle sales, where the system combines what the seller enters with verified vehicle data and keeps human review and editing in the process.